**Is there a way to keep a browser screenshot from Claude Code as an actual file? And how would I find it afterward?**

Ask for it explicitly. In a Claude Code session with Chrome integration active, meaning Claude Code is connected to the Claude in Chrome browser extension (start one with `claude --chrome`), tell Claude to save the screenshot to disk:

```text
Take a screenshot of the checkout page and save it to disk
```

Claude writes the image to disk and then reports the file path, so the reply itself tells you where the screenshot is. Chrome integration requires a direct Anthropic plan (Pro, Max, Ultra, Team, or Enterprise) and isn't supported on Windows Subsystem for Linux (WSL).